Halfway through a late-night outage at a streaming radio company, Noor reads the assistant's explanation and suspects the cause is something else entirely. She wants to know how the diagnosis was reached and whether her alternative will get a fair look.

In Anthropic's On-Call Kit, the diagnosis comes from the `triage` skill, a markdown instruction file for that one job. It tells Claude to classify the symptom, load the matching reference file, check `lessons.md` (where resolved incidents are recorded) for known causes, and post a grounded diagnosis with evidence links. Each claim links to the log line or dashboard panel behind it, so Noor can follow the evidence herself.

Pushback is part of the kit's incident loop. When the human on-call asks whether it could be something else, Claude checks the new hypothesis against the data and reports back either way.